Text in a streamed Claude Messages API response arrives in fragments that need not be whole words, such as `"ello frien"`. To know where a fragment belongs, read the event's `index`, which points to the `content` block it updates. To know what kind of update it is, read the type inside `delta`. The carrier event is `content_block_delta`, and for text the full payload looks like `{"type": "content_block_delta", "index": 0, "delta": {"type": "text_delta", "text": "ello frien"}}`.